**Q: Creating a federation issuer and listing them share one URL in the Claude platform's beta organization API, right?**

Yes, they share a path, and the HTTP method decides which operation runs:

```
POST /v1/organizations/federation_issuers
GET  /v1/organizations/federation_issuers
```

A **POST** to that path is Create Federation Issuer, while a **GET** is List Federation Issuers. Neither call puts an issuer identifier in the path. Both need an OAuth access token with the `org:admin` scope, obtained from `ant auth login --scope org:admin` or a workload identity federation rule, and an Admin API key is not accepted for either.